**Decision guide: moving a workload from Sonnet 5 to Claude Sonnet 5.5**

A team that runs Sonnet 5 can work through four questions before switching to Anthropic's Claude Sonnet 5.5.

**Does the work match the model's strengths?** According to Anthropic, Claude Sonnet 5.5 does best at fixing bugs, at well-scoped everyday tasks, and at turning out polished documents, slides, and spreadsheets. A workload made up of those jobs falls within the areas that Anthropic highlights.

**Do speed and cost matter?** Anthropic says that Sonnet 5.5 is a clear upgrade over Sonnet 5. By its figures, output is generated more than 30% faster, and most work costs up to 30% less, even though the price per token is unchanged.

**Does any request use `tool_choice` type `any` or `tool`?** The `tool_choice` parameter controls how the model chooses among the tools it has been given. If the code sets either of those two types, Claude Sonnet 5.5 answers with a 400 error, so those requests have to be changed before the move.

**Do conversations pass between accounts?** Thinking blocks are the pieces of a response that contain the model's reasoning. Claude Sonnet 5.5 restricts who may send them back: only the account that produced the blocks, or an account linked to it. A design in which one account generates a conversation and an unlinked account continues it cannot send those thinking blocks back.

The first two questions concern the benefit of switching. The last two identify behavior of Claude Sonnet 5.5 that may require changes to an integration.